The access error `claude_tag_writes_not_enabled` describes the organization, not the request. In the Claude Tag API, which is in beta for Claude Enterprise organizations only, it arrives with status `403` and this message:

```text
changes through the Claude Tag API are not enabled for this organization
```

An organization that receives it can only read through this API. Its Anthropic account team can say what the organization is able to change.